**Q: We get a big pile of PDF reports every week and want Claude to go through all of them. Is there something better than looping over single API calls?**

Yes. For high-volume PDF processing on Claude Platform, use the Message Batches API. It lets you process many PDFs in one request: you bundle the individual Messages requests, each carrying its document and its prompt, and submit them together as a batch. In the Python SDK, the call that submits the bundle is `client.messages.batches.create`, which takes a `requests` list.

Plan for the work to run asynchronously. Your code submits the batch first and retrieves Claude's answers about the PDFs once processing has ended.